Sarah Mehta builds against Claude Platform on AWS and uses Claude Code's `/claude-api` skill for help with API work. She had seen the skill fall back to SDK code or curl commands on her platform, and she wonders whether a newer version works differently.

Claude Code 2.1.304 updated the `/claude-api` skill on exactly this point. On Claude Platform on AWS, the skill now uses the `ant` CLI instead of falling back to the SDK or curl. Once Sarah is on 2.1.304, she invokes the skill as before:

```
/claude-api
```

When her work targets Claude Platform on AWS, the skill goes through the `ant` command-line tool where it earlier dropped back to the SDK or curl.